**`HookEvent`: agent, task, elicitation and environment events**

`HookEvent` in the TypeScript Agent SDK names the available hook events, and its list extends beyond tools and sessions. For subagents, teammates, tasks and elicitation it has `SubagentStart`, `SubagentStop`, `TeammateIdle`, `TaskCreated`, `TaskCompleted`, `Elicitation` and `ElicitationResult`. For configuration, directories, worktrees, instructions and files it has `ConfigChange`, `DirectoryAdded`, `WorktreeCreate`, `WorktreeRemove`, `InstructionsLoaded`, `CwdChanged` and `FileChanged`.

```typescript
const events: HookEvent[] = [
  "SubagentStart", "SubagentStop", "TeammateIdle",
  "TaskCreated", "TaskCompleted",
  "Elicitation", "ElicitationResult",
  "ConfigChange", "DirectoryAdded",
  "WorktreeCreate", "WorktreeRemove",
  "InstructionsLoaded", "CwdChanged", "FileChanged",
];
```